**Asking Versus Building: Two Ways to Use Vibe.co with Claude**

Vibe.co's listing on the Claude marketplace shows two kinds of request that an advertiser on the streaming TV platform can make. One is headed "Ask a question, get an answer" and the other "Go from idea to campaign."

| | Asking | Building |
|---|---|---|
| Request | A question about existing campaigns | A description of a new campaign |
| Claude's output | An answer | A drafted budget, schedule, audiences and channels, with creatives attached |
| User's next step | Acting on the answer | Reviewing, then publishing when ready |

On the asking side, the listing offers three examples. An advertiser might want to know how campaigns performed last week and what is driving CPA (cost per acquisition). Another question is which channels and creatives produce the most purchases, and a third is which campaigns have not spent in the last 7 days. Claude can also look things up by browsing TV inventory, searching locations and getting answers from the Vibe help center.

On the building side, the example is a retargeting campaign aimed at California site visitors, set at $200/day and optimized for purchases. Claude can edit campaigns and strategies as well as build them, and it can upload video creatives.

The names of the tools for campaigns, strategies and advertisers suggest a similar divide. Six begin with "list" or "get": `list_campaigns`, `get_campaign_details`, `list_strategies`, `get_strategy_details`, `list_advertisers` and `get_advertiser_details`. The other two are `create_or_update_campaign` and `publish_campaign`.